**Q: Claude Code took a wrong turn three messages ago and edited several files on that basis. I never turned on any kind of backup, so I guess I'm stuck patching it forward?**

You aren't stuck. The `/rewind` command in Claude Code rolls back to an earlier point in the conversation, and the rollback includes the file changes Claude made along the way. It works like an undo button for the whole conversation, so you don't need to untangle the bad edits by fixing forward.

There was also nothing for you to turn on. Checkpointing, the feature behind these rollbacks, is automatic and needs no setup. Type `/rewind` and choose the point just before Claude went down the wrong path.